A mobile developer is about to go on leave and wonders how to tell when a written approach is detailed enough for a colleague to pick up. The plan mode play in Anthropic's AI-native SDLC playbook supplies both steps and a stopping test.

He starts Claude Code in plan mode, where Claude reads the codebase without editing it. He gives Claude `intent.md` (the original idea) and `spec.md` (the approved requirements and design) and asks for an implementation plan that names the files that change, the order of the work, and the tests that prove it.

Next he interrogates the plan with three questions: what the change could break, which step is most risky, and what other options Claude chose not to take. He keeps iterating until an engineer who has never seen the conversation could implement the change from the plan alone.